**Why "late" doesn't mean "final": vocabulary for Claude's async tools**

It is easy to assume that the first answer to a slow tool call is always a placeholder and the later one is always the outcome. Async tools on the Claude Messages API keep those ideas apart by asking two independent questions about every `tool_result` block.

*When was it sent?* If it is in the `user` message immediately after the call, it is the first result. Anything later for the same call is a late result.

*Does it end the call?* With `status: "running"`, it is a running result and doesn't. Without it, the block is a final result and does.

Consider a build tool whose call has the ID `toolu_01`. The application sends these blocks at three different points in the conversation:

```json
{ "type": "tool_result", "tool_use_id": "toolu_01", "content": "Build started.", "status": "running" }
{ "type": "tool_result", "tool_use_id": "toolu_01", "content": "Compiled. Linking now.", "status": "running" }
{ "type": "tool_result", "tool_use_id": "toolu_01", "content": "Build succeeded." }
```

Block one is first and running. Block two is late and running. Block three is late and final. The same `status` value appears on blocks one and two with different roles: in the first position it turns the call into an async call, and in a late position it forms a progress update. Either way the call stays open.

Blocks two and three are not in the message next to the call, and they reach it by repeating its `tool_use_id`.

This applies to custom tools that the request defines, on Claude Opus 4.8 and newer models, with the wait tool declared in `tools`. No dedicated beta header is required, and the feature has nothing to do with async functions such as Python's `AsyncAnthropic`.